**Q: What are these "encrypted" 400 errors in Claude Code about? I never encrypted anything.**

The API did the encrypting. Results from its hosted web search tool carry encrypted fields, and these errors mean that your conversation history holds such content and the API can't decrypt it:

```text
API Error: 400 ... Invalid `encrypted_content` in `search_result` block
API Error: 400 ... Invalid `encrypted_index` in `text` block
API Error: 400 ... Failed to decrypt web search result content
API Error: 400 ... Invalid `encrypted_stdout` in `encrypted_code_execution_result` block
```

The first three wordings concern the hosted web-search content itself. The fourth, `encrypted_stdout`, refers to the output of a hosted code execution program that read those search results, which the API also encrypts.